A seat upgrade on a monthly Claude Team plan is prorated by the days left in the month. In Anthropic's example, with US prices and no taxes, five Standard seats are upgraded to Premium seats on January 15, leaving 16 days in January. The cost is ($100 × 5 seats × 16 days) ÷ 31 days = $258.06, charged to the payment method on January 15.